**Q: Where do I click to add a second Slack workspace to Claude Tag?**

As an Owner in your Claude organization who is also a Workspace Admin (or Grid Org Admin) in the new Slack workspace, follow these steps:

1. Go to **Claude's access > Channels > Slack**, at claude.ai/admin-settings/claude-tag/channels/slack.
2. On the **General** tab, under **Connected workspaces**, click **Connect new**.
3. Paste the pairing code into the dialog. Claude sends you this code when you post `@Claude connect`, with no other text, in a channel that belongs to just the new workspace.
4. Once the code is accepted, click **Next** and work through the remaining steps.
5. Click **Launch Claude** on the last step.

The workspace then shows as **Active** in the **Connected workspaces** list.